**Code review: request bodies for Update External Key (Claude API)**

A teammate submitted a script that edits an external key config, which is an organization's CMEK (customer-managed encryption key) configuration. A workspace already references the config. The script posts this JSON to the Update External Key endpoint:

```json
{
  "display_name": "",
  "geo": "eu"
}
```

**Comment 1, on `display_name`.** Renaming is allowed, since `display_name` stays editable even after a workspace references the config. The value is the problem. This optional parameter takes a string or null, and the human-friendly name must run from 1 to 255 characters, so an empty string falls below the minimum.

**Comment 2, on `geo`.** Two rules are broken here. The parameter sets the data residency geo, and only `us` is supported: the accepted values are `"us"` or null. Beyond that, `geo` cannot be changed once any workspace references the config. The parameter is optional, so drop it.

**Comment 3, on the planned follow-up.** The pull request description proposes a later commit that changes `provider_config` on the same config. That optional parameter holds the KMS (key management service) provider identity and auth coordinates, and it accepts an `AWSExternalKeyConfig`, a `GCPExternalKeyConfig`, an `AzureExternalKeyConfigParam` or null. It is under the same lock as `geo`, so the change is not possible while a workspace references this config.

**Suggested body:**

```json
{
  "display_name": "prod-us-key"
}
```